A game studio's narrative agent rewrites its `system` prompt when the player enters a new chapter and rebuilds its `tools` list when new actions unlock. Each rewrite restarts the Claude API prompt cache, which depends on the start of the request staying the same.

Most such edits have an append-only form that keeps the cached prefix:

- For new chapter instructions, add a mid-conversation system message, which is a `role: "system"` message inside `messages`, instead of editing `system`.
- For actions that unlock or expire, use `tool_addition` and `tool_removal` blocks instead of editing `tools`.
- For text that should not persist, such as a one-turn hint, use a turn-scoped reminder (`clear_at`).

Each form leaves the earlier content untouched. Availability varies by model, so the studio needs to confirm that its model supports each one before replacing the rewrites.